**"Sent no response or progress" error in Claude Code**

An MCP tool that stays silent too long gets cut off, and Claude sees an error like the one below, where `300s` means five minutes:

```plaintext
MCP server "rooms" tool "install_on_tablets" sent no response or progress for 300s; aborting.
```

Claude Code aborted the call because neither a result nor a progress update arrived in time. Five minutes is the default over HTTP, while stdio connections get 30 minutes by default. The limit that was reached is called the idle timeout.